Some user tasks are beyond what one request to the Claude API can finish. A developer facing such a task has two strategies available. The first is to chain several calls to Claude in a predetermined order, which is called a workflow. The second is to supply Claude with a goal plus tools and expect it to work out how to reach the goal, which is called an agent.